When Claude reads a Messages thread or writes an Apple Note, the work takes place on a Mac and not on an iPhone. A user looking for an iPhone integration to do this is looking in the wrong place, because the capability comes from two extensions of the Claude for Desktop app. One is called "Read and Send iMessages" and the other is "Read and Write Apple Notes".